# Worked example: onboarding four developers to Claude Code through the Claude Console

Priya administers a small company that prefers API-based billing, so she sets up Claude Code access through the Claude Console. The company already has a Console account; creating a new one would have worked equally well.

**Adding users.** She has two methods available: setting up SSO (single sign-on), or a bulk invite. She chooses the invite, opens the Members page at platform.claude.com/settings/members, and clicks **Invite to organization**.

**Assigning roles.** Each invitation needs one of two roles. Three of the developers only use Claude Code, so they get the **Claude Code** role, which limits them to creating Claude Code API keys. The fourth also needs other kinds of keys, so he gets the **Developer** role, which can create any kind of API key.

**What each developer does.** Priya sends all four the same checklist:

1. Accept the Console invite.
2. Check the system requirements.
3. Install Claude Code.
4. Log in with Console account credentials.

**Logging in without a key.** One developer asks whether she has to create an API key at all. On Claude Code v2.1.242 or later she doesn't: a Console sign-in can work with no key, even in an organization that doesn't let developers create keys. Since her shell sets `ANTHROPIC_API_KEY`, she clears it first:

```bash
unset ANTHROPIC_API_KEY
claude
```

At the `/login` prompt she chooses the Anthropic Console account, and Claude Code asks how she wants to sign in. Had the organization turned off sign-ins without an API key, she would have had to pick **Create an API key** instead.